**Troubleshooting HIPAA enablement in Claude organization settings**

These entries apply to the HIPAA-ready offering for Claude Enterprise plans, which the organization turns on by accepting a Business Associate Agreement (BAA).

**"Enable" is grayed out for the Primary Owner.**
Not every Enterprise organization can enable HIPAA from organization settings. Hover over the button to see what to do next. If it tells you to contact Anthropic Support, reach out and request HIPAA.

**An Owner or Admin can't complete the flow.**
This is expected. Accepting the BAA and enabling HIPAA are reserved for the Primary Owner, and no other Owner or Admin can do it on the organization's behalf. Ask the Primary Owner to sign in and finish enablement.

**A school or district sees no HIPAA option under Organization settings > Data and privacy.**
Claude for Teachers school and district organizations don't have HIPAA configuration. They handle student data under the K-12 Terms of Service and K-12 Data Processing Agreement, with FERPA-configured protections.

**Nobody is sure whether HIPAA is on.**
Open the HIPAA Compliance section of organization settings. A checkmark there confirms that the organization is configured to process protected health information (PHI) through Claude in accordance with HIPAA. Without the checkmark HIPAA isn't enabled, even if a request has been sent to Support.

**The checkmark is present, but Claude Code or Cowork isn't covered.**
Enabling HIPAA alone doesn't bring either product under the BAA. The Primary Owner must also apply the HIPAA configuration to Claude Code (local mode) and Cowork (local mode), a step currently open only to organizations with an Anthropic account team. "Unified Claude Coverage for HIPAA customers" explains how to get the configuration and how to prepare.